**Q: How narrow does an OpenShell rule proposal need to be, and what happens on the agent's side once it's submitted?**

The OpenShell Policy Advisor guide from v0.1.2 asks for the narrowest rule, which it spells out as the exact host, the exact port, the exact binary when it is known, the exact method and the smallest safe path.

After submitting, the agent saves the `accepted_chunk_ids` from the response, which are the IDs of the operations that the gateway accepted. It tells the developer what it proposed. Then, for each accepted chunk ID, it makes this call on the sandbox-local policy API at `http://policy.local` and acts on the result:

```
GET /v1/proposals/{chunk_id}/wait?timeout=300
```